**What comes back when I validate a vault credential?**

*I'm new to Managed Agents. If I call the beta `mcp_oauth_validate` endpoint on the Claude API, do I just get true or false?*

You get a fuller `BetaManagedAgentsCredentialValidation` object whose `type` is `"vault_credential_validation"`. `credential_id` and `vault_id` say what was checked, `status` is the overall verdict, and `validated_at` is the date-time of the probe. `has_refresh_token` tells you whether a refresh token is configured, while `mcp_probe` and `refresh` carry details of a failed probe step and of any refresh attempt. A successful check looks like this:

```json
{
  "credential_id": "vcrd_011CZkZEMt8gZan2iYPQfSkw",
  "has_refresh_token": true,
  "mcp_probe": null,
  "refresh": null,
  "status": "valid",
  "type": "vault_credential_validation",
  "validated_at": "2026-03-15T10:00:00Z",
  "vault_id": "vlt_011CZkZDLs7fYzm1hXNPeRjv"
}
```